**Q: I've already locked down who sees what in our email and contract tools. Does Claude for small business give staff a way around that?**

It doesn't. Anthropic says Claude respects the permissions already set in each tool, so an employee who can't see something in Gmail or Docusign today can't see it through Claude either. Claude's own view is limited in two ways: it sees only what the connected account is allowed to see, and only when a workflow you've turned on needs it. You also see which tool Claude is touching before anything runs, and you can disconnect any tool at any time in Settings.